Half price on both sides of a Claude Sonnet 5.5 request is available through one submission route. Take a workload with 10 million input tokens and 1 million output tokens. At the base rates of $2 and $10 per million tokens, it costs $20 plus $10, or $30. With 50% taken off input and output, the total is $15. The route that earns this discount is the Batch API.